The product lead for a Spanish conversation-practice app sees that some lessons on Claude Fable 5.1 lose the model's earlier reasoning. Her engineer has a count of affected lessons but cannot say what it costs.

Claude Fable 5.1 has preserved thinking: editing an earlier turn invalidates every later `thinking` block, and `drop_block` discards those blocks instead of failing the request. Arm 2 of the three-arm protocol, the eval-based validation of a migration, supplies the missing figure.

The engineer runs the unfixed harness with `drop_block` set in the eval runner's configuration, never in production code. For every response, the runner records `input_transformations`, the entries that identify dropped blocks. Those records are joined to each conversation's score and token usage. Comparing lessons that lost reasoning with lessons that kept it shows whether the first group scored worse or used more tokens, and by how much.